The executive-briefing skill in Anthropic's GitHub repository anthropics/claude-agent-sdk-demos structures its briefings around BLUF, short for Bottom Line Up Front. Its instruction reads: "Start with the conclusion. Executives are busy - lead with what matters." A briefing written under this skill, which belongs to the repository's research agent, therefore opens with the conclusion and places the supporting material after it.